**Need a prompt that gets Claude to write context for a RAG chunk. Got one?**

This wording works for contextual retrieval, the technique in which Claude writes a snippet placing each chunk within its source document before indexing. It states the task, supplies the source text in `<document>` tags and the chunk in `<chunk>` tags, and ends by limiting the reply to the context alone. Replace `{source_text}` and `{text_chunk}` with your own content.

```
Write a short and succinct snippet of text to situate this chunk within the
overall source document for the purposes of improving search retrieval of the chunk.

Here is the original source document:
<document>
{source_text}
</document>

Here is the chunk we want to situate within the whole document:
<chunk>
{text_chunk}
</chunk>

Answer only with the succinct context and nothing else.
```